**I'm tidying up our Terraform config. Claude is off in one of our Claude Tag Slack channels, so deleting the `enabled = false` line should just leave it off, right?**

Not reliably: deleting that line can switch Claude on. When `enabled` is removed from, or left out of, the `settings` of an `anthropic_beta_claude_tag_slack_channel` resource in the Anthropic Terraform provider, Terraform clears the stored value and the channel inherits the setting. Claude is on when nothing sets `enabled`, so clearing a stored `false` can turn it on. To keep Claude off, state it explicitly:

```terraform
settings = {
  enabled = false
}
```

The first apply on a channel that is already set up clears an omitted `enabled` as well, and the plan does not list it. Importing the channel and running a plan shows what is stored.